**Q: New here. Where do I get the key for the Claude Code Agent Proxy, and can anyone on my team do it?**

The Agent Proxy key is issued at **Organization settings > Cloud environments**, found at claude.ai/admin-settings/cloud-environments. Only someone with permission to manage the whole organization can issue it, so if you lack that permission, line up a colleague who has it before you begin setting up the self-hosted Agent Proxy (public beta).

Two related points apply. Update all of the self-hosted environment's runners before issuing its first Agent Proxy key. Once you have the key, store it only where the proxy reads it, and enter it yourself in your own terminal.